More than $200K in additional pipeline and a same-day $20K annual plan trace back to a single sales conversation in one Anthropic customer story. A customer had made six attempts in two weeks to upgrade, and a support chatbot kept misrouting them, a problem that had gone undetected. The new pipeline came from that channel after the routing was fixed. The transcript was surfaced by Claude Code, and the finding tipped OpusClip's decision to use it for go-to-market work.